After his last holiday, Sam, a data analyst, came back to a stack of automated posts nobody had read: two Friday summaries and two Monday reminder lists. They came from routines, the scheduled jobs he had asked Claude Tag (Claude in Slack) to run in his personal channel.

This time he can stop them before he goes by including one line in his message to `@Claude` in that channel:

```text
Pause this channel's scheduled posts until I say I'm back.
```

The pause covers that channel's own routines, such as the Friday digest of open threads and the Monday sweep of unfinished commitments, so nothing scheduled accumulates while he is out. On his return he tells Claude he is back and asks it to turn the channel's scheduled posts on again.